A browser-automation script at a ski-resort snow-report service logs into the Claude Console and clicks through the setup screens whenever a new background job needs access to Claude. Its maintainer wants the settings in version control, with no simulated clicks.

Claude Platform's Admin API covers this. It creates and manages the resources of Workload Identity Federation (WIF), the mechanism by which a workload exchanges its own identity token for an Anthropic access token. The endpoints handle service accounts, federation issuers and federation rules, and they share the `/v1/organizations` path prefix with the rest of the Admin API.

The team can keep the configuration in infrastructure as code, provision it from CI and reproduce it in other organizations. Each request needs an OAuth bearer token with the `org:admin` scope. A federation rule that grants `org:admin` to a workload still has to be created in the Console.